**Decision guide: fresh key material or a different key?**

"We need to change our key" can mean two things for a Claude Platform team using customer-managed encryption keys (CMEK). One is routine, and the other can't be done inside an existing workspace. Work out which is meant before planning anything.

**The goal is new key material under the same key.** This is rotation. Perform it in your key management service (KMS), at the interval you choose. Claude requires no action, and there is nothing to undo. Keep the earlier key versions enabled, and don't treat destroying material as a tidy-up step: when key material is destroyed, Anthropic can't recover the data the key protects.

**The goal is a separate key, perhaps one created by another team.** The current workspace can't adopt it. Attaching a key is a one-way step, and an attached key can't be replaced. Create a new workspace with the other key and move your traffic there.

**The goal is to run without CMEK.** An attached key can't be removed either, so the workspace can't go back to having none. The path is again a new workspace, this time with no key, followed by a traffic move.

**You are on Claude Enterprise.** Rotation within the same key works as described above. The other two goals have no path: the key is added to the organization, and there's no way to change keys or stop using CMEK within that organization.